**Disconnect**

**Disconnect** signs Claude out of the service that a connector links it to. The option is on the connector's page or in that page's three-dot menu; reach the page by selecting the connector at claude.ai/customize/connectors/yours. After you disconnect, the page shows **Connect**, which lets you sign in again later. Taking the connector off your account is a separate action called **Remove**.